# Design note: stored server definitions in the MCP Inspector CLI

The MCP Inspector CLI can take a Model Context Protocol (MCP) server's definition from a catalog or config file instead of the command line. This note covers what such a definition controls and which methods need no connection.

**One resolution across clients.** A server loaded from a file brings its own headers, timeouts, OAuth, protocol era and roots to the connection. The CLI resolves them exactly as the Inspector's TUI and web client do. The `--header` flag is a narrow override: it takes the place of the file's headers for one run and touches neither timeouts nor OAuth.

**Roots have a single durable home.** No flag sets roots, and `roots/set` is not among the CLI's methods, which leaves the config file. Whatever roots are configured get advertised at connect time, so they are available once a server asks with `roots/list`. `@modelcontextprotocol/server-filesystem` depends on this to discover its allowed directories.

**Server Cards as another origin.** When a server publishes a Server Card, `--server-card <url>` fills in the URL and headers from it.

**Methods that never connect.**

| Method | Needs | Effect |
| - | - | - |
| `servers/list` | Nothing | Reads the catalog |
| `servers/show` | `--server` | Reads one entry |
| `servers/add` | `--server`, plus a positional target or `--server-url` | Writes an entry |
| `servers/edit` | `--server`, plus what to change | Changes an entry |
| `servers/remove` | `--server` | Removes an entry |
| `server-card/check` | A card URL, an AI Catalog URL or a domain | Checks how a Server Card is hosted |